**I left a huge Claude Code conversation open in my terminal over lunch, and when I came back it had been compacted. Why did it do that on its own?**

That was idle compaction, which Claude Code 2.1.299 (October 14, 2026) added in the terminal. When a conversation of 200K+ tokens sits idle for about 54 minutes, Claude Code compacts it before its one-hour prompt cache expires. Your next message then doesn't have to reprocess the whole conversation.

You have two controls, and both need v2.1.290 or later. The `CLAUDE_CODE_IDLE_COMPACT_MIN_TOKENS` environment variable changes the 200K-token minimum. To turn the feature off, put this in settings.json:

```json
{
  "idleCompaction": false
}
```

Run `claude --version` to see which version you have installed.